Filling in a launch checklist for a board-game rules assistant, the lead developer reaches three blanks about giving the agent packaged expertise: release stage, where it runs, and what remains after a run.

That expertise comes from skills in Claude Managed Agents. The feature is in beta and uses the beta header `managed-agents-2026-04-01`. It is offered, in beta on each, through the Claude API, Amazon Bedrock, Claude Platform on AWS, and Claude Models on Google Cloud (Anthropic managed). On Amazon Bedrock, agents get their skills from folders.

As for what remains, the feature is not eligible for zero data retention (ZDR), with one exception: self-hosted Managed Agents under Legacy ZDR. Sessions are stateful resources, and their transcripts persist until you delete them, so removing old rules-question transcripts is a step the developer has to take.